Two tickets reach Amara's help desk at a design agency. A freelancer's contract has ended, and she should no longer belong to the agency's Anthropic organization. An art director left himself logged in on a borrowed laptop and asks to be logged out.

These are different operations, and the Anthropic TypeScript SDK has a separate beta method for each under `client.beta.organization.users`. `remove` takes the user out of the organization with a DELETE request and returns `UserRemoveResponse`. `signOut` signs the user out with a POST request and returns `BetaOrganizationUser`.

```ts
// DELETE /v1/organizations/users/{user_id}
await client.beta.organization.users.remove(freelancerID);

// POST /v1/organizations/users/{user_id}/sign_out
await client.beta.organization.users.signOut(directorID, { ...params });
```

Here `client` is the SDK client. `remove` accepts only the user ID, while `signOut` also takes a parameter object, shown as `params`. Amara uses `remove` for the freelancer and `signOut` for the director.